**Q: I think I can start a Claude Managed Agents job against a rubric, walk away, and have something tell me when it finishes. Is that actually supported?**

A: Yes. In Claude Managed Agents you can define an outcome, let the agent run, and be notified by a webhook when the agent is done. Defining an outcome means writing a rubric that describes what success looks like. The agent works toward that rubric, a separate grader evaluates the output, and the agent takes another pass when something isn't right. Anthropic made both outcomes and webhooks available to developers building with Managed Agents on May 19, 2026.